**`token_type` in per-user cost rows**

`token_type` is a row field in the response of `GET /v1/organizations/analytics/user_cost_report`, the legacy Get Per-User Cost endpoint for Claude Enterprise plans. It names the kind of token a row's cost belongs to when the row's `cost_type` (its cost component) is `tokens`, and it is null otherwise. The field takes one of five values:

- `cache_creation.ephemeral_1h_input_tokens`
- `cache_creation.ephemeral_5m_input_tokens`
- `cache_read_input_tokens`
- `output_tokens`
- `uncached_input_tokens`